**Q: The `/resume` list in Claude Code labels each session with the first thing I typed, doesn't it?**

It did before Claude Code 2.1.69. That release changed the `/resume` picker, the list of sessions to resume, to show your most recent prompt instead of the first one. The change also resolved some titles appearing as `(session)`.

Version 2.1.69 made a second change to resuming. After compaction, the step that summarizes a conversation, resuming was changed to no longer produce a preamble recap before continuing.